A research agent that runs on Monday, is shut down, and starts a new session on Tuesday needs its findings kept somewhere that outlasts both the conversation and the process. For Claude API agents, that place is a directory in which Claude writes files and later reads them back, with the contents intact after a restart. This cross-session pattern is called memory.